**Prompt audits and latency**

A prompt audit reviews instructions, skills and tool descriptions that were written for older Claude models. It is one way to trim input in a Claude API application and so reduce the tokens that add to time to first token. An audit does not always shorten text, though: it can lengthen the description of an under-described tool. For that reason, the diff that an audit produces should be timed like any other latency change.